**Designs and slide decks in a Claude Desktop on 3P export**

Designs and slide decks are part of the export file of Claude Desktop on third-party (3P), even while `artifactsEnabled`, `artifactsDesignEnabled`, or `artifactsSlidesEnabled` is off. The comments on them are left out. For each design or deck, the file holds the files of up to five saves and its uploads, which can include content that the user has since removed. The file also holds the contents of the design's or deck's own database, the place where a script in the design or deck can store data.